# Worked example: adding one repository and downgrading another in a Claude Tag Bundle

A team's Claude Tag Bundle controls which GitHub repositories Claude can use from Slack. The examples use the Python SDK with the Claude Tag API, a beta for Claude Enterprise organizations only. The Bundle starts with `acme-labs/*` and `acme/api` on its write list and `acme/docs` on its read-only list.

## Step 1: grant write access to `acme/web`

First verify that `acme/web` is in a connected GitHub organization and that Claude's GitHub App reaches it, since the App's installation decides which repositories are in reach. Then send the existing entries along with the new one:

```python
client = anthropic.Anthropic()

result = client.beta.organization.claude_tag.bundles.repositories.update(
    "capp_011CZkZjLP1cWxj5EtMmdgbq",
    repositories=["acme-labs/*", "acme/api", "acme/web"],
)
```

Both lists come back in the response, and `read_only_repositories` is still `["acme/docs"]`.

## Step 2: make `acme/api` read-only

Moving a repository between lists takes both lists in a single request:

```python
result = client.beta.organization.claude_tag.bundles.repositories.update(
    "capp_011CZkZjLP1cWxj5EtMmdgbq",
    repositories=["acme-labs/*", "acme/web"],
    read_only_repositories=["acme/api", "acme/docs"],
)
```

The two lists can't overlap. `acme-labs/*` can stay here because `acme/api` has a different owner, `acme`. If the repository being downgraded belonged to `acme-labs`, the request would also have to replace the `acme-labs/*` entry that covers it.

## Step 3: consider other Bundles

This Bundle now grants only reading of `acme/api`. If a second Bundle lists it with write access, Claude remains able to write to it in any channel where that Bundle grants the access.